**Error code `external_storage_in_workspace_policy`**

`external_storage_in_workspace_policy` shows up in `error.details.error_code` when a Claude Admin API request to delete an External Storage fails because your organization's policy lists the bucket. The External Storage is Anthropic's record of a bucket used for customer-owned storage in Enterprise Frontier Safeguards (beta). To resolve it, take the bucket out of the policy in the Claude Console and send the delete again.